**Q: Which tools does binder-gauntlet reference for aggregation risk, and how does AGGRESCAN decide what's a hot spot?**

The thresholds reference of Anthropic's binder-gauntlet skill groups them by approach. It lists spatial aggregation propensity (SAP) and the Developability Index; Aggrescan3D 2.0 as a structure-based tool; CamSol, Protein-Sol and NetSolP as sequence-based tools; and TANGO and AGGRESCAN for β-aggregation. AGGRESCAN (Conchillo-Solé et al., BMC Bioinformatics 2007) defines a hot spot as 5 or more consecutive residues whose windowed propensity is above threshold and that contain no proline. The window is 5 for sequences of up to 75 residues and 7 for sequences of up to 175.